A Ruby application that streams Claude responses and wants an estimate of the tokens in each thinking block delta can use a beta that Anthropic's Ruby SDK began supporting on 2026-05-21. The support shipped in version 1.43.0 as that release's only listed feature, and the beta is called thinking-token-count.